When a workspace on Claude Platform on AWS handles Zero Data Retention (ZDR) data that must not persist server-side, IAM can restrict the features that principals use in it. The two operations to block are uploading files and creating message batches, and synchronous inference can remain open. A Deny statement scoped to the workspace ARN achieves this by naming `aws-external-anthropic:CreateFile` and `aws-external-anthropic:CreateBatchInference`. This arrangement is the feature lockdown policy for a ZDR-sensitive workspace.